The clinical-trial-protocol skill in Anthropic's anthropics/healthcare GitHub repository treats any `.md` file in its `assets/` directory as a clinical protocol template. A template here is a reference that guides both the structure of the generated protocol and its content. The skill does not name one fixed template file. According to its documentation, the system automatically detects whichever templates are available in that directory and uses them dynamically while producing protocols for medical devices or drugs.